# Decision guide: which Claude Code environment variable do I set?

Claude Code gained several opt-in and opt-out variables in May 2026. Start from the need.

**"I want Claude Code to upgrade itself through my package manager."**
Set `CLAUDE_CODE_PACKAGE_MANAGER_AUTO_UPDATE`, added in 2.1.129 (May 6, 2026). It applies to Homebrew and WinGet installations. With the variable set, Claude Code ran the upgrade command in the background and then prompted for a restart.

**"My gateway's models should appear in `/model`."**
Set `CLAUDE_CODE_ENABLE_GATEWAY_MODEL_DISCOVERY=1`. A gateway here is an Anthropic-compatible endpoint that `ANTHROPIC_BASE_URL` points at. Reading its `/v1/models` list was automatic in 2.1.126–2.1.128 and became opt-in with 2.1.129.

**"I want to scroll the conversation with my terminal's own scrollback."**
Set `CLAUDE_CODE_DISABLE_ALTERNATE_SCREEN=1`, introduced in 2.1.132 (May 6, 2026). It opted out of the fullscreen alternate-screen renderer and left the conversation in native scrollback.

**"Our enterprise captures survey responses through OpenTelemetry."**
Set `CLAUDE_CODE_ENABLE_FEEDBACK_SURVEY_FOR_OTEL`, which arrived in 2.1.136 (May 8, 2026) to re-enable the session quality survey for that case.

| Need | Variable | Condition |
|---|---|---|
| Background upgrades | `CLAUDE_CODE_PACKAGE_MANAGER_AUTO_UPDATE` | Homebrew or WinGet, 2.1.129+ |
| Gateway models in `/model` | `CLAUDE_CODE_ENABLE_GATEWAY_MODEL_DISCOVERY=1` | Gateway, 2.1.129+ |
| Native scrollback | `CLAUDE_CODE_DISABLE_ALTERNATE_SCREEN=1` | 2.1.132+ |
| Quality survey | `CLAUDE_CODE_ENABLE_FEEDBACK_SURVEY_FOR_OTEL` | Enterprise OTel capture, 2.1.136+ |

A developer behind a gateway who prefers native scrollback would combine two of them:

```bash
export CLAUDE_CODE_ENABLE_GATEWAY_MODEL_DISCOVERY=1
export CLAUDE_CODE_DISABLE_ALTERNATE_SCREEN=1
```